`$.ui.view` is a call that Claude Code 2.1.300 added for mods. Given an object containing `agentId`, it shows that agent's transcript in the main view when the user asks for it. Given an empty object, it goes back. The two forms are:

```js
$.ui.view({ agentId })  // show an agent's transcript in the main view
$.ui.view({})           // go back
```